Claude fits two common customer support workloads. The first is repetition: Claude deals efficiently with large numbers of similar questions, which leaves human agents free for more complex issues. The second is synthesis: Claude can quickly retrieve, process and combine material from vast knowledge bases, while a human agent might need time to research or to consult multiple sources. Anthropic's customer support agent guide lists both among its indicators for automating part of support.